A software lead at an advisory firm is tired of integration projects that drag on for months and depend on outside vendors. He asks whether any peer firm reports doing more of that work with its own developers.

One firm said so in a quote in Anthropic's announcement of Claude for Financial Advisors, originally published September 14, 2026. The quote opened: "MCPs are fundamentally changing how we build technology for advisors." With Claude and Zocks, the AI meeting assistant for financial advisors, integrated directly into its stack, the firm said that problems that once required months of configuration and dependence on outside partners could increasingly be solved by its own development team.

The firm said this lets it move faster and build around the way advisors actually operate, making the technology adapt to advisors. The claim reflects one firm's experience, and its wording was "increasingly," which stops short of every problem.